A team lead skims the warning lists in a protein design report, sees no mention of a problem she worries about, and is ready to tell colleagues that the candidates are clear of it.

Before she does, she should turn to section 9 of the dossier. In binder-gauntlet, the miniprotein binder design and checking skill in Anthropic's `life-sciences` repository, the honest-limits language has one sentence on scope: "Not checked (section 9) lists everything this dossier does not cover; absence from the flag lists above is not evidence of absence."

A problem may be missing from the flag lists because the dossier never examined it. The "Not checked" list in `dossier.md` is where those gaps are recorded, so she can look there to see whether her concern falls outside what was covered. A missing flag alone does not show that the problem is absent.